sales@anthropic.com is the address for discussing enterprise pricing on the Claude API. Enterprise customers with specific needs can raise four subjects there: custom rate limits, volume discounts, dedicated support and custom terms. The same conversation can be started by contacting sales from the Claude Console. Volume discounts, one of the four, are negotiated on a case-by-case basis.